Quotas for Claude models on Google Cloud take the form of per-minute limits. They cover three quantities, namely requests, input tokens and output tokens, and they apply for each model family and endpoint location. Provisioned throughput is a separate Google Cloud capability, under which a customer pays a fixed fee for reserved capacity instead of paying as it goes.